Getting an `access_token` and its `expires_in` value for a Zoom Server-to-Server OAuth app takes one POST request. The Client ID and Client Secret are joined with a colon, base64-encoded and sent as Basic authorization:

```javascript
'Authorization': 'Basic ' + Buffer.from(`${CLIENT_ID}:${CLIENT_SECRET}`).toString('base64')
```

The Account ID goes in the body, after the grant type:

```javascript
'grant_type=account_credentials&account_id=' + ACCOUNT_ID
```

The endpoint is `https://zoom.us/oauth/token`. This request is shown in "Backend Automation with Server-to-Server OAuth", a guide in the Zoom plugin for Claude.